**Separating interpretation from computation: the Kepler architecture**

Financial reporting has to be auditable. Each figure in a regulatory filing, a deal pitch or a research report must be checkable against source documents. Anthropic's April 30, 2026 article on the startup Kepler describes why neither older tools nor AI systems solved this alone.

Traditional analytics tools can pull data, but analysts still do the verification. Such a system cannot read a freeform question, break it into steps, or work out that one metric needs three different line items across specific fiscal periods. AI systems can do that interpretive work, but they do it in the same step as the computation. The model therefore generates the numbers, and the model can make mistakes.

Kepler Finance, Kepler's research platform, divides the two jobs. Claude serves as the reasoning and interpretation layer for plain-English questions, and deterministic infrastructure makes the answers instantly verifiable. For any operation that must be provably correct, such as computing a ratio or resolving a fiscal period, Claude can invoke a deterministic execution environment. A proprietary ontology maps financial concepts to precise definitions and formulas, and it can be customized on a per-use basis. Security and access control restrictions apply at every step and decide which data sources a given user can pull from.

The article says this division also lets a small team build at scale. Claude takes on interpretation that would otherwise need many domain-specific NLP engineers, and Kepler's infrastructure handles the rest. Since the architecture is modular, the team can improve reasoning at one stage and leave the rest of the pipeline untouched, so capabilities that would take a large team months can be built in weeks.